**Q: What does the news and estimates phase of the S&P Global earnings preview skill cover?**

That is Phase 4, "News, Estimates & Sector Intelligence," of the `earnings-preview-single` skill in the partner-built S&P Global plugin, which lives in Anthropic's `anthropics/financial-services` GitHub repository. The skill produces a 4-5 page equity research earnings preview for one company. In Phase 4 it tells Claude to run five queries through the Kensho Grounding MCP `search` tool, one of the skill's two permitted data sources. The five queries cover earnings estimates, analyst ratings, risks, recent news and the sector outlook. None is optional: the skill's instruction about the searches is "Do NOT skip any."